`anthropic.types` supplies the type annotations in Anthropic's Python async tool loop example for the Claude Messages API. `ToolUnionParam` types the `tools` list, which holds the custom tools and the wait tool together. `ToolResultBlockParam` types the results that go back to Claude. The example also imports `MessageParam` for the conversation history and `ContentBlock` for the content of a response.

```python
from anthropic.types import (
    ContentBlock,
    MessageParam,
    ToolResultBlockParam,
    ToolUnionParam,
)
```